Looking something up online and reading a web page are both things an agent can do on self-hosted Claude Managed Agents, though a server left at its defaults has these abilities switched off. The searching and reading happen by way of the server's inference provider. The tools involved are called `web_search` and `web_fetch`, together known as the web tools.